Searching Addgene's catalog for plasmids and viral preps from Claude is done by connecting an Addgene account. The Claude marketplace carries a listing for this purpose, with an "Add to Claude" link and the instruction "Connect your Addgene account to search Addgene's catalog for plasmids and viral preps." That listing is the Addgene plugin.